# The ResilientRTMSConnection Class in the Zoom Plugin's RTMS Bot

Zoom's Real-Time Media Streams (RTMS) deliver meeting media to a bot over WebSockets. The Zoom plugin, found at `partner-built/zoom-plugin` in Anthropic's knowledge-work-plugins GitHub repository, includes an example RTMS bot in JavaScript. That bot keeps two sockets open, one for signaling and one for media, and a class named `ResilientRTMSConnection` restores them when they drop in the middle of a stream.

The constructor takes `rtmsInfo` and `config`. It stores the two sockets as `signalingWs` and `mediaWs` and keeps a `reconnectionAttempt` counter whose initial value is 0.

Opening the connection follows a fixed order: signaling first, media second, and the reconnection handlers last. A failure along the way is logged and then rethrown to the caller.

```javascript
async connect() {
    try {
        this.signalingWs = await connectSignalingWithRetry(
            this.rtmsInfo.signalingUrl,
            this.rtmsInfo.sessionKey
        );
        this.mediaWs = await connectMediaWithRetry(
            this.rtmsInfo.mediaUrl,
            this.signalingWs
        );
        this.setupReconnectionHandlers();
    } catch (error) {
        console.error('[RTMS] Initial connection failed:', error);
        throw error;
    }
}
```

Inside `setupReconnectionHandlers()`, one disconnection handler serves both sockets. It is bound to each socket's `close` event, which means the loss of either socket leads back to `connect()`. An `error` event is treated differently, since the class writes it to the log and does nothing more.

```javascript
this.signalingWs.on('close', handleDisconnection('SIGNALING'));
this.mediaWs.on('close', handleDisconnection('MEDIA'));
```

Reconnection has a limit. Each disconnection increments the counter, and once it is greater than `config.reconnect_max_attempts` the handler stops trying and calls `cleanup()`, which shuts both sockets:

```javascript
cleanup() {
    if (this.signalingWs) this.signalingWs.close();
    if (this.mediaWs) this.mediaWs.close();
}
```